After reading an introduction to configuring a coding assistant, a university lab's research programmer still has one question: where can he learn how to control what the tool is permitted to do? The article he read was Anthropic's "Using CLAUDE.md files: Customizing Claude Code for your codebase," dated November 25, 2025. It explains CLAUDE.md, a configuration file that gives Claude persistent context about a project, such as its structure, coding standards and workflows.

On permissions, the guide sends readers to another place. For more information on setting permissions for Claude Code, it points to the settings.json documentation at code.claude.com. The programmer's next step is to open code.claude.com and read the documentation for settings.json.